Spring cleaning at a ski resort: staff are told to remove the recurring snow-report jobs and seasonal workspaces they set up in Claude. The developer who compiles the season review from those conversations wonders whether the history outlives the tidy-up.

It does not. Deleting a Cowork scheduled task also deletes the sessions that its runs started, and the Activity Feed does not record those deletions. When a user deletes a project in the new projects experience, the sessions of its conversation and threads go with it. Deleting such a project through the Compliance API removes its remote sessions too.

Deleted remote sessions cannot be recovered through the Compliance API, so the export has to come first. With a Claude Enterprise Compliance Access Key holding `read:compliance_user_data`, the developer lists the remote sessions and saves each transcript before the cleanup notice goes out.